**Resumable Messages requests sent to an older Claude model**

Resumable Messages (beta header `resumption-2026-10-08`) pause a turn and return a resumption token that a later request uses to continue. On the Claude API, support covers Claude Opus 4.8 and Claude 5 and later models. An earlier model doesn't reject a request that enables the feature. It accepts the request, with a narrow limit: it can pause only directly after a server tool call or a server tool result. At any other point in the response, such a model has no place to pause.